Suppose a project tag key once had a list of values and was later switched to allow any value, so its `allow_any_value` is now `true`. Asking for that key's values through List Project Tag Values, in the Claude Admin API's project tags beta for eligible Claude Enterprise organizations, fails although the old list still exists. Any key with `allow_any_value` equal to `true` gets the same answer: HTTP `400` with the error code `tag_key_not_list`.